**We're moving batches to Claude Opus 5.6 and Sonnet 5.6. The long-output beta carries over, right?**

*Our report generator uses Message Batches with the 300k output beta. I figured the 5.6 models would accept it too.*

It does not carry over. Neither Claude Opus 5.6 nor Claude Sonnet 5.6 supports the `output-300k-2026-03-24` beta. That beta raises the cap on `max_tokens`, the per-request output limit, to 300,000 for Message Batches, and it does so only on the models that support it. Before you switch the model in those jobs, check which requests actually depend on the higher cap. Requests that need it have to stay on a model that supports the beta, and requests sent to Claude Opus 5.6 or Claude Sonnet 5.6 can't count on it.